If you attach no encryption key to a Claude Platform workspace, your data is still encrypted: Anthropic uses its own key, known as the Anthropic-managed key. To have the data encrypted with a key held in your key management service instead, you attach a customer-managed key (CMEK). On a workspace with live traffic, the wait before that key takes effect can be as long as a day, which matters when scheduling checks or a production move.